A data journalist asks an agent to draft some analysis files, steps away for lunch, and sends a follow-up message afterward. The container that did the first round of work is gone by then. Are her files gone too?

They are not, in the self-hosted sandbox of the MongoDB Atlas cookbook for Claude Managed Agents (anthropics/claude-cookbooks). Every per-session container gets a `/workspace` directory, which is the agent's working tree and the place where skills download. That directory is backed by a Docker volume belonging to the session, named `cma-ws-<session_id>`. Because the volume outlives any single container, the working tree and the downloaded skills survive across containers for that one session, and her next message finds them in place.

The volume remains after the container removes itself. When she no longer needs the session's files, `docker volume rm` discards it.